**I only know `user` and `assistant` roles. Is there anything else I can put mid-conversation?** *Asking because rewriting our prompt and tool list costs us thinking on Claude Fable 5.1.*

Yes. The Claude API has a feature called mid-conversation system messages and tool changes. It covers messages with `role: "system"`, `clear_at`, `tool_addition` and `tool_removal`. It also covers defining a tool inside a message, and that part needs the beta `inline-tools-2026-09-15`.

The feature is relevant to your problem because, on models with preserved thinking, each thinking block's `signature` records the top-level `system` prompt, the set of `tools` and every earlier message. Re-rendering the prompt or growing the tool list between requests changes that record, so the reasoning after the edit is dropped or the request fails.